An in-house lawyer at a logistics firm has two questions on his desk. One concerns how federal courts and Ohio courts treat an issue, and the other concerns a supplier dispute governed by German law. For both he wants answers whose authorities he can click through and check.

The CoCounsel Legal plugin for Claude, which brings Westlaw Deep Research to CoCounsel Legal subscribers, fits only the first question. It runs jurisdiction-specific research across U.S. federal and state law and returns a fully cited report, with citations linked to Westlaw and Practical Law sources. He can ask the federal and Ohio question in natural language and follow the links in the report.

The German question has to go elsewhere, because foreign or non-U.S. law is listed among the things the plugin is not meant for.